**Case count and rep count bind an eval estimate**

The case count (N) and rep count (R, the repetitions per case) in the cost formula of a Claude eval define what was approved and what gets run. The estimate is valid for those two numbers only. If either one changes, redo the estimate and present it again. Once the full run has completed, replace the projected cost with the measured cost wherever it was written down.